Output tokens are priced at roughly 5x input tokens, according to Lydia Hallie's article on Claude Code sessions (August 14, 2026), and the gap comes from GPU time. Writing thinking, tool calls and visible text happens token by token, so 200 tokens require 200 consecutive runs of the model. That writing phase is called decode. The reading phase before it, which takes in the system prompt, `CLAUDE.md`, the message, files read and command output, occupies the GPU far less per token and is called prefill.